A translation agency wants to know whether machine drafts match its staff's work. The coordinator's scoring prompt presents one text as "human" and the other as the candidate, and the staff version wins nearly every time, even when it contains a slip.

The eval-audit-and-sweep skill's audit checklist, from the "Picking the Right Model" workshop in Anthropic's cwc-workshops GitHub repository, calls this label deference. It is one of the biases it lists for an LLM judge, a model that scores responses. The checklist says judges defer to whatever is framed as authoritative, regardless of quality. The check is that the judge is not told which response is the "reference," "baseline," or "human" answer. For the coordinator, that means removing such labels from the judge prompt so that neither translation is marked as the authoritative one when the two are compared.